A custom skill written for Claude doesn't have to be limited to one platform. Authors who want their skill, a directory of instructions built around skill.md, to work elsewhere should write it to the guidelines of an open standard. The portability extends to those platforms that adopt the standard. That standard is the Agent Skills specification, found at agentskills.io.